**The tagged diff in Claude API latency work**

A tagged diff is how a latency change to a Claude API application is delivered: one change per diff, with a label that states the evidence behind it. Keeping changes apart lets the effect of each be distinguished from the others. The label is one of three. *Measured* means the change was timed and also checked on the eval, the project's test of answer quality. *Quality not checked* means it was timed at most. *Proposed* is the third tag. A diff is committed only when the user says so.